`file_id` is the identifier by which a Claude Messages API request points to a file stored with the Files API. The file is uploaded a single time, and each later request names it inside a content block instead of carrying the file again. In the Anthropic Python SDK (0.124.0 or later), the value comes from the `id` of the object that `client.files.upload` returns.

```python
uploaded = client.files.upload(file=Path("handbook.pdf"))
block = {"type": "document", "source": {"type": "file", "file_id": uploaded.id}}
```

The same `block` can appear in multiple API calls without another upload.